Vendor support decides the outcome even after a company hears yes from Anthropic. Picture a business whose engineers use Claude in a third-party coding assistant. It applied from the vendor's link, confirmed on the form that its use is internal (the only use that this approval covers), and was approved. Its requests through that assistant get the beta feature only if the vendor supports it. The feature is Enterprise Frontier Safeguards, abbreviated EFS.